**Telemetry Destinations in the Claude API: The Core Endpoints**

The Claude API's beta Telemetry Destinations endpoints manage the OpenTelemetry destinations that belong to an organization. A telemetry destination is a registered place to which the API exports spans. Five operations cover its life from registration to removal, and all of them sit under one path:

```
POST   /v1/organizations/telemetry_destinations
GET    /v1/organizations/telemetry_destinations
GET    /v1/organizations/telemetry_destinations/{destination_id}
POST   /v1/organizations/telemetry_destinations/{destination_id}
DELETE /v1/organizations/telemetry_destinations/{destination_id}
```

The first two calls act on the collection. A `POST` to the collection path registers an OpenTelemetry destination for the organization. A `GET` on that path lists the organization's destinations with the newest first, and it can optionally be narrowed to the destinations that cover given workspaces.

The other three calls address a single destination through its `{destination_id}`. A `GET` reads three things: the destination's configuration, its state, and its most recent delivery results. Updates use `POST`, and an update can change the destination's settings, its state, or which workspaces it covers. `DELETE` removes the destination, and its workspace list is deleted along with it.

Because `POST` serves both creation and updating, the path tells the two apart. Without a destination ID the request registers a destination, and with one it modifies an existing destination.

What the exported spans contain depends on the destination's content mode. The type is `BetaTelemetryDestinationContentMode`, and it has exactly two values, `"metadata_only"` and `"content"`. Anthropic's OpenTelemetry export guide describes what the spans contain in each mode.